**Q: My teammates won't remember that our Claude Code mod's command exists, let alone that it takes an argument. Can I show them some help in the interface?**

Yes, two fields of the registration do this, each in a different place. Here is a command registered from a mod's `session.start` hook:

```javascript
on('session.start', async ($, e, next) => {
  await $.command.register({ name: 'standup', description: 'Summarize what changed today', argumentHint: '[days]' })
  return next(e)
})
```

The `description` appears next to `/standup` in the list that Claude Code shows when a user types `/`, once the session has started. The `argumentHint` shows up later: after the user types the command and a space, it appears in the prompt, which then reads `/standup [days]`. Your teammates find the command through the description and learn about its argument from the hint.